**A URL to get right the first time**

During code review of a newsroom's story-assignment agent, someone spots a renewal URL copied from an old tutorial. The author replies that he can patch it after launch.

He can't. The code creates an `mcp_oauth` vault credential in Claude Managed Agents (beta, header `managed-agents-2026-04-01`), the type for MCP servers that use OAuth 2.0. Its `refresh` block lets Anthropic renew expired access tokens, and every refresh request goes to the URL in `refresh.token_endpoint`. That field is fixed once the credential is created.

The value has to be the token endpoint of the OAuth flow that issued the refresh token. A Python fragment of the `auth` dictionary for Slack:

```python
"refresh": {
    "token_endpoint": "https://slack.com/api/oauth.v2.user.access",
    "client_id": "1234567890.0987654321",
    "scope": "channels:read chat:write",
    "refresh_token": "xoxe-1-...",
    "token_endpoint_auth": {
        "type": "client_secret_post",
        "client_secret": "abc123...",
    },
},
```